**Deep Navy and Cream Compared in the Ocean Depths Palette**

Ocean Depths, a theme in the theme-factory skill of Anthropic's anthropics/skills repository, works with four colors. The theme file gives each one a name and a hexadecimal code.

| Color | Code |
|---|---|
| Deep Navy | `#1a2332` |
| Teal | `#2d8b8b` |
| Seafoam | `#a8dadc` |
| Cream | `#f1faee` |

Two of the four can serve as backgrounds, and they differ in how the file describes them. Deep Navy (`#1a2332`) has one role: it is the primary background color. Cream (`#f1faee`) has two, since it is used both for text and for light backgrounds. On a page with the primary background, then, Deep Navy sits behind the content and Cream carries the words. Where a light background is wanted, Cream takes that place. It is also the only color of the four whose entry mentions text.

Teal and Seafoam, the middle entries in the table, are the theme's accents, and the file assigns neither of them a background role.

The same file says what this palette is meant to dress. Its recommendation is that Ocean Depths is best used for corporate presentations, financial reports, professional consulting decks and trust-building content. A financial report styled with the theme would therefore use `#1a2332` as its primary background and `#f1faee` for text and for any light backgrounds.